**My Contracts casebook is enormous and I'm short on time. I assumed the case-brief skill in Anthropic's law-student plugin could tell me which cases will be tested so I can skip briefing the rest. Is that how it works?**

That assumption is mistaken. Telling you what will be on the exam is one of the things the `/case-brief` skill, in the law-student plugin of the claude-for-legal repository, says it does not do. Its advice is "Brief everything; the exam will surprise you." What the skill does adjust is depth: Claude matches the format in your saved preferences, which can be as short as a one-line brief giving the rule and the citation.